# Code review: MCP helper setup for the Java and C# services

Both services in this change run their own Model Context Protocol (MCP) client and are adopting the Anthropic SDK's client-side MCP helpers, which convert MCP types to Claude API types.

**Java dependencies.** The Maven file lists only the base SDK:

```xml
<dependency>
    <groupId>com.anthropic</groupId>
    <artifactId>anthropic-java</artifactId>
    <version>3.27.0</version>
</dependency>
```

The helpers are in a separate artifact. Keep that entry and add this one:

```xml
<dependency>
    <groupId>com.anthropic</groupId>
    <artifactId>anthropic-java-mcp</artifactId>
    <version>3.27.0</version>
</dependency>
```

The build currently targets Java 8. The base SDK accepts that, but the MCP artifact requires at least Java 17, so raise the version in this change.

**Java calls.** Replace the hand-written converters. `BetaMcp.mcpTools(tools, mcpClient)` produces Claude API tools for `client.beta().messages().toolRunner()`, the beta tool runner that executes tools automatically. For prompt messages use `BetaMcp.mcpMessages(messages)`. A resource becomes message content through `BetaMcp.mcpResourceContents(resource)`, and `BetaMcp.mcpResourceFiles(resource)` prepares it for file upload.

**C# dependencies.** Only the helper package was added. The MCP client itself comes from the official `ModelContextProtocol` package, so both commands are needed:

```bash
dotnet add package Anthropic.Mcp
dotnet add package ModelContextProtocol
```

**C# calls.** The class name `BetaMcp` matches Java's, but the methods differ. The tool helper is `BetaMcp.ListToolsAsync(mcpClient)`, which takes the client alone, and its tools go to `client.Beta.Messages.ToolRunner()`. Prompt messages convert with `BetaMcp.Messages(messages)`. For resources, `BetaMcp.ResourceToContent(resource)` gives a content block and `BetaMcp.ResourceToFile(resource)` gives a file object to upload.